**Wordings of the Claude Code startup timeout**

`Subprocess initialization did not complete within` opens the startup timeout error in three places: the VS Code extension's output logs, the extension's sign-in screen, and Agent SDK applications. The time limit follows, then what Claude Code reported. Inside a VS Code conversation, the same failure begins differently:

```text
Claude Code didn’t finish starting in time. The logs show how far it got. Slow plugins, MCP servers, hooks, disks, or network can cause this.
```

In VS Code extension v2.1.304 through v2.1.335, the conversation error started with `Claude Code did not finish starting`.